**Q: I've sent plenty of demand letters, and the trouble usually comes from side effects nobody considered. Does /demand-intake in Anthropic's claude-for-legal plugin set look at how a letter could backfire on us?**

It does, in the downside-tolerance question (number 10) of its strategic block. Four kinds of exposure are covered:

- Reputational exposure if the dispute becomes public.
- Precedent risk, meaning whether the letter sets a pattern that affects other matters.
- Regulatory or disclosure implications, for example whether this is the kind of dispute that becomes a 10-Q item.
- Insurance implications, namely whether sending the demand without tendering to the insurance carrier waives coverage.

The strategic block is asked when the demand is material under the skill's heuristic or when you pass `--full`.